**Q: I saw "Code Review" written with capital letters next to Claude Code. Is that the name of an actual feature, or just a description of asking Claude to look over my code?**

It's the name of a feature. Code Review is something that you set up for Claude Code, the product that lets you use Claude in your terminal to write, review, and ship code. Reviewing is part of Claude Code's general purpose, while the capitalized name refers to this particular feature with its own setup. The Claude Help Center article for it is "Set up Code Review for Claude Code." Automated security reviews in Claude Code are treated in a separate article.